**I need the exact model IDs that work when building Managed Agents in the Claude Console. Does anyone have the full list?**

Twenty models are supported for building Claude Managed Agents in the Console, grouped here by family:

- Fable: `claude-fable-5-2`, `claude-fable-5-1`, `claude-fable-5`
- Mythos: `claude-mythos-5-2`, `claude-mythos-5-1`, `claude-mythos-5`, `claude-mythos-preview`
- Opus: `claude-opus-5-6`, `claude-opus-5-5`, `claude-opus-5`, `claude-opus-4-8`, `claude-opus-4-7`, `claude-opus-4-6`, `claude-opus-4-5-20251101`
- Sonnet: `claude-sonnet-5-6`, `claude-sonnet-5-5`, `claude-sonnet-5`, `claude-sonnet-4-6`
- Haiku: `claude-haiku-5-5`, `claude-haiku-4-5-20251001`

Two of the IDs end in a date, `claude-opus-4-5-20251101` and `claude-haiku-4-5-20251001`. You pick the model in the builder's model and system prompt field. The Console agent builder is in beta on every model, so no choice from this list changes that status.